A nonprofit revives a grant-drafting script that has sat untouched for a long while. The API key is valid and the network is fine, yet every call fails. The volunteer developer adds retries, which change nothing, and then notices that the script is configured to use Claude 2.1.

The model is the cause. Anthropic retired Claude 2.0, Claude 2.1, and Claude Sonnet 3 on July 21, 2025, and all Claude API requests to these three models return an error. Retrying cannot help, and switching to Claude 2.0 or Claude Sonnet 3 would fail in the same way. The fix is to point the script at a model that has not been retired. The Model deprecations page on Claude Platform has more on these retirements.